At the end of a busy stretch, a sticker designer wonders which of her designs sold best on Etsy and whether this month beat the last one. She would like one report instead of counting orders by hand.

The `month-summary` skill gives her that report. It belongs to Order Management for Etsy, a plugin listed in the Claude marketplace for managing Etsy orders in chat. The skill sums up Etsy orders for a month, covering the number of orders, items, order value, top products, options and countries. It is meant for when a seller wants an order report, asks what sold best, or compares two months. Her first question is answered by the top products, and her second by comparing the two months' order counts and order value.